**Q: I assumed the Claude Tag bundle list came back alphabetically by name and included every single Bundle. My output looks shuffled. What's going on?**

Both assumptions are off. The Claude API's beta List Bundles endpoint, `GET /v1/organizations/claude_tag/bundles`, sorts by creation time. It returns your organization's Bundles newest first, using the `created_at` timestamp, so the most recently created Bundle comes at the top. If you want the Bundles in order of `display_name`, sort them in your own code after fetching them.

The list also leaves one category out. Any Bundle that Claude Tag manages for itself is not listed, so its absence from the response is expected behavior.